Consider three files that a team adds next to `SKILL.md`: a Markdown workflow guide, a script called `validate.py`, and a template. The first counts as instructions, meaning extra Markdown with specialized guidance and workflows. The second counts as code, the category for executable scripts, which also covers `fill_form.py`. The third counts as a resource, along with database schemas, API documentation and examples. Together these three types make up Level 3 content in Agent Skills, the filesystem-based packages of expertise that Claude uses on Claude Platform.